**Q: I just took over admin duties for Claude for Government at my agency. Which setting decides the models my people can pick in Claude Desktop?**

It's the **Allowed models** setting on each seat tier. Your organization assigns a seat tier to each member, and the member's model picker in Claude Desktop lists the models allowed for that tier. To give a group a model or take one away, change the allowed models of their tier.

Keep the timing in mind. Access changes right when you make the edit, but a member's picker reflects it only the next time they start Claude Desktop. Also, newer models can require a newer version of the app, so a member on an older version may be missing an allowed model.